`user_profile_ids` is an optional argument of the `anthropic_beta_workspaces` data source in the Anthropic Terraform provider. It is a list of strings, and it returns only the Workspaces that have one of the given user profiles attached. User profile IDs have the form `uprof_...`, and the list holds at most 10 of them. An empty list matches nothing. `before_id` isn't accepted with this filter, so paging goes forward with `after_id`.

```hcl
user_profile_ids = ["uprof_..."]
```